Whether an observability platform can receive traces of Messages API requests and Claude Managed Agents sessions comes down to one question: does it accept OTLP (the OpenTelemetry Protocol)? According to Anthropic, any platform that does can be sent these traces. The feature that delivers them is OpenTelemetry export, which Anthropic announced as a beta on October 14, 2026.